**Q: So Vuetify MCP isn't read-only? It can also make things like demos and short links?**

Right, it can create items as well as retrieve them. Vuetify MCP, Vuetify's official hosted Model Context Protocol server, has these tools for bins, links and playgrounds:

```
create_vuetify_bin
create_vuetify_link
create_vuetify_playground
get_all_bins
get_all_links
get_all_playgrounds
get_bin
get_playground
```

It also includes a `create_bug_report` tool. One condition applies: creating or updating Vuetify Bins, Playground demos and vtfy.link short URLs uses Vuetify One OAuth, not a pasted API key. The server's public documentation tools, by contrast, work with no account.